**Finding parent join proposals in the Claude Compliance API**

When an organization parent join proposal is created, the event appears in the list of activities that `GET /v1/compliance/activities` returns. The record can name the incoming organization in two fields, `incoming_organization_id` and `incoming_organization_uuid`, though either one may be missing or null, so a parser cannot depend on them being filled. In the Claude Compliance API response schema the object is `OrgParentJoinProposalCreated`, and its `type` value is `org_parent_join_proposal_created`.